**HOMER command for motifs on significant scATAC-seq peaks? I'm following the bio-research plugin's PeakVI workflow.**

Here is the command that the scvi-tools skill's PeakVI reference, part of Anthropic's bio-research plugin, gives for that step:

```
findMotifsGenome.pl significant_peaks.bed hg38 motif_output/ -size 200
```

The first argument, `significant_peaks.bed`, is the headerless, tab-separated BED file of significant differentially accessible peaks exported after the PeakVI analysis. It is followed by the genome `hg38`, the output directory `motif_output/`, and the option `-size 200`. You run it after writing the BED file from Python. HOMER is one of three motif tools the reference names; MEME and chromVAR are the others, though only HOMER gets a sample command.